Estimating a kitchen renovation takes many turns: measurements, materials, then trade-offs that build on earlier reasoning. The estimator app runs on Claude Fable 5.1, and its developer wants to hand some mid-chat turns to an older Claude model without losing the thread of thought.

The Claude API checks whether the model reading a `thinking` block can read blocks from the model that produced it. A block that fails this model check is dropped for that request, and the request still succeeds.

That leaves two options. If the estimate needs the earlier reasoning on every turn, keep the conversation on the model that produced the thinking, and switch models only at conversation boundaries, such as when a new project chat starts. If the product needs the older model on some turns, accept that those turns run without the newer model's reasoning. No edit to the history changes this.